**What happens when the server can't decide whether a call is safe under `auto`, and how does a pause show up in the events?**

In Claude Managed Agents, a tool call that the `auto` permission policy paused looks like this on its tool-use event:

```json
"evaluated_permission": "ask",
"evaluation": {
  "type": "auto",
  "evaluated_permission": { "type": "ask", "reason_code": "indeterminate" }
}
```

This pairing means that the server reached no determination and paused the call for your approval. Treat it as you would under `always_ask` and respond with a `user.tool_confirmation` event:

```json
{ "type": "user.tool_confirmation", "tool_use_id": "sevt_abc123", "result": "allow" }
```

Base the decision to respond on `evaluated_permission` being `"ask"`. The `indeterminate` reason code can also accompany a `"deny"`, where the server did not hold the call for approval.